**`multiagent.coordinator.agents.agent`**

`agent` is the object found inside each entry of `multiagent.coordinator.agents`, the list of agents that a coordinator may spawn as session threads. It is part of the `anthropic_beta_bedrock_agent` data source, which the Anthropic Terraform provider offers for reading a Managed Agents agent on Amazon Bedrock. The object carries two fields, both read-only: `id` is a String and `version` is a Number.

```
multiagent.coordinator.agents.agent.id       (String)
multiagent.coordinator.agents.agent.version  (Number)
```